A supervising partner reviews the work his team produces and asks one question of every statement: where did this come from? When a junior lawyer proposes using an interactive tool to help with research, he wants to know whether he can trace its results back to the underlying material.

The junior lawyer is proposing an artifact from the Claude for Legal gallery, a collection of interactive tools such as trackers and dashboards for specific legal tasks. According to Anthropic's changelog, each answer or output in these artifacts links to its source. For the partner, the method is direct: when an artifact such as Tabular review or Regulatory horizon scan gives an answer, he follows the link attached to it and reads the source himself.